**Q:** My weather lookup in Go produces a sentence like "The weather in Paris is sunny, 72°F". The handler's return type looks intimidating. Where does my sentence actually go?

**A:** It goes in the `Text` field of a text block, and that block goes in the union's `OfText` field. Handlers for the Anthropic Go SDK's beta tool runner return the pair `(anthropic.BetaToolResultBlockParamContentUnion, error)`, so a successful text result looks like this:

```go
func(ctx context.Context, input GetWeatherInput) (anthropic.BetaToolResultBlockParamContentUnion, error) {
    return anthropic.BetaToolResultBlockParamContentUnion{
        OfText: &anthropic.BetaTextBlockParam{
            Text: fmt.Sprintf("The weather in %s is sunny, 72°F", input.City),
        },
    }, nil
}
```

`GetWeatherInput` is the tool's input struct, with a `City` string field. Notice the `&`: `OfText` takes a pointer to `anthropic.BetaTextBlockParam`. The second return value is `nil` because the lookup succeeded.